**Did Claude Code pick up my change?**

Dmitri, a site reliability engineer, has just edited `~/.claude/settings.json` so that Claude Code alerts him when it is waiting for input. Before trying to trigger the alert, he wants confirmation that the configuration is in place, and rereading the JSON a fourth time isn't telling him anything new.

His alert is a Claude Code hook, a user-defined shell command attached to a lifecycle event, and Claude Code has a hooks browser for checking it. Dmitri types `/hooks` at the Claude Code prompt and the browser opens. A newly configured hook appears in the list under its event name, so he looks under `Notification`, the event he used. Once he has seen it there, he presses `Esc` to go back to the CLI.